**Worked example: reading below the top answers in the 2026 State of AI Agents Report**

Suppose an analyst wants to see how far lower-ranked answers fell behind the leaders in the 2026 State of AI Agents Report on claude.com. All figures are shares of total respondents unless noted.

**Step 1: tasks already impactful.** Beyond coding, data analysis and report generation led at 60% (65% of enterprises), and internal process automation followed at 48% (52% of enterprises). Managing and summarizing internal knowledge bases drew 41%, complex customer query resolution 35%, competitor and market monitoring 30%, and personalized content creation 25%. The gap from first to last is 35 percentage points. The last item varied by size, at 32% among startups and small and medium-sized businesses and 23% among enterprises.

**Step 2: agents planned for the next 12 months.** After research and reporting (56%) came supply chain optimization (49%), product development (48%), financial planning and analysis (47%), regulatory compliance (41%), recruitment (39%) and vendor procurement (31%), a gap of 25 points. The report took this breadth as a move toward agents as enterprise-wide infrastructure rather than department-specific tools.

**Step 3: the lower half of functions by expected impact.** Finance and accounting drew 41%, HR and recruiting 39%, education and training 36%, and legal and compliance 20%.

**Step 4: the least expected outcomes.** These were revenue growth or new revenue streams (29%), faster time-to-market (27%), stronger compliance or risk management (23%), and new products, services or business models (19%).

**Cross-check.** Compliance appears in three of the questions. While 41% intended to build regulatory compliance agents, 23% expected stronger compliance or risk management, and 20% expected the biggest impact in legal and compliance.